More skills and plugins for a range of financial workflows are being actively built, according to a statement that also asks users which additions would help them most: "We'd love to hear what would be most useful to you!" The statement comes from the makers of the partner-built S&P Global plugin and appears in that plugin's README, at plugins/partner-built/spglobal/README.md in Anthropic's anthropics/financial-services repository on GitHub.